**Q: I created a custom GitHub App for the Claude Code Action and downloaded its private key. I assume the secret should hold the path or filename of the `.pem` file, and that's the only app credential I need to store?**

No on both counts. The secret holds the contents of the downloaded `.pem` file, and the Claude Code Action setup guide asks for two app secrets. Add them in your repository under Settings → Secrets and variables → Actions:

- `APP_ID`: the ID of your GitHub App, which you can find in the app settings.
- `APP_PRIVATE_KEY`: the contents of the `.pem` file that you downloaded after generating the private key.

The workflow then reads them as `${{ secrets.APP_ID }}` and `${{ secrets.APP_PRIVATE_KEY }}`.